A wedding-planning assistant loses the couple's whole conversation on some calls. Its PHP code passes the chat history as `messages`, then tries to add one more turn through the extra body values, expecting the two to be merged:

```php
requestOptions: RequestOptions::with(
    extraBodyParams: ['messages' => [['role' => 'user', 'content' => 'Suggest a venue']]],
),
```

In the Anthropic PHP SDK, a key in `extraBodyParams` that matches a documented parameter replaces that entire parameter, nested values included. Here the single turn overwrites the history. The fix is to append the new turn to the documented `messages` argument and reserve `extraBodyParams` for fields that have no argument of their own. Query parameters have a related rule: set each one in a single place, either as a documented parameter or in `extraQueryParams`, and not in both.